**What is Savri? I saw it in the Claude marketplace and couldn't tell.**

Savri is a web analytics platform, listed in the Claude marketplace on claude.com under the tagline "Privacy-friendly web analytics, ask in plain English." It describes itself as privacy-first. According to its listing, Savri is GDPR-compliant by default, uses no cookies, does not store IP addresses, and holds no PII (personally identifiable information). Those privacy statements are Savri's own description of its platform. The marketplace entry offers a Claude Connector, which lets a Savri user reach their analytics from a chat with Claude.